**Building an allowlist for the fallback credit beta**

*I want to attach `fallback-credit-2026-07-01` only where it's supported. Fable and Mythos have matching version numbers, so can I assume both go back to version 5?*

They don't line up. Fallback credit, which is in beta, supports three Fable versions and two Mythos versions. The full list by family:

- Fable: `claude-fable-5-2`, `claude-fable-5-1`, `claude-fable-5`
- Mythos: `claude-mythos-5-2`, `claude-mythos-5-1`
- Opus: `claude-opus-5-6`, `claude-opus-5-5`, `claude-opus-5`
- Sonnet: `claude-sonnet-5-6`, `claude-sonnet-5-5`

Copy the IDs exactly instead of generating them from a pattern. Support for the feature is also a separate matter from redemption, since a token works only on a model that's a permitted fallback for the refusal that issued it.